**How `/deploy-checklist` customizes its checklist**

`/deploy-checklist`, a skill in the Engineering plugin of Anthropic's knowledge-work-plugins repository, adjusts its standard pre-deployment checklist according to what the user says about the deploy. The skill gives three examples. Saying "We use feature flags" adds flag verification steps. Saying "This includes a database migration" adds migration-specific checks. Saying "This is a breaking API change" adds consumer notification steps.